**Timing decides whether an instruction edit applies**

Some instruction files in Claude Code respond to a mid-session edit only if the edit comes early enough. Change such a file before Claude Code has loaded it and the new text is what gets used. Change it afterward and the version already recorded in the conversation history stays as it was. This applies to the files that load on demand: CLAUDE.md files nested in subdirectories and rules that carry `paths:` frontmatter.